**Why does the Helm shutdown for a Claude Enterprise MCP tunnel chain the uninstall behind `&&`? I'd normally uninstall right away.**

The `&&` holds the uninstall back until the gateway pods have been deleted. You scale the deployment to zero replicas, wait for the pods to disappear, and `helm uninstall` runs only if that wait succeeds:

```bash
kubectl -n mcp-tunnel scale deployment/mcp-tunnel --replicas=0
kubectl -n mcp-tunnel wait --for=delete pod --timeout=330s \
  -l app.kubernetes.io/instance=mcp-tunnel,app.kubernetes.io/component=gateway &&
  helm uninstall mcp-tunnel -n mcp-tunnel
```

The wait allows 330 seconds. Should it time out, run `kubectl -n mcp-tunnel get pods` and look for a stuck pod before trying the commands again. If your install uses another install name, replace `mcp-tunnel` with it throughout.